**Following an agent from first thought to final outcome**

Reasoning, tool calls, tool results and the final outcome each reach your program as a separate message while an agent runs. New messages keep arriving through the cycle of thinking, using a tool, looking at what came back and choosing what to do next, until the task is done or an error occurs. In the Claude Agent SDK this stream is the `query` loop, written with `async for` in Python and `for await` in TypeScript.